**I never edited the history, so why `model_binding_mismatch`?**

*Our router moves conversations between Claude models. I assumed preserved thinking only cared about changed messages.*

There are two checks. On Claude API models with preserved thinking, such as Claude Fable 5.2 and Claude Haiku 5.5, each `thinking` block's `signature` records both the conversation that produced it and the model that produced it. The prefix check compares the earlier conversation as you sent it. A separate model check decides whether the current model can read the block at all.

Routing a conversation to a model that cannot read its earlier thinking yields `model_binding_mismatch`. In a migration report, track this separately as "Reasoning lost by routing": list the conversations routed that way, the turns affected, and the routing decision you recommend.